Priya runs developer tooling for a mobile games studio whose engineers sign in to Claude Code through Claude Console (API). The studio has bought Claude Enterprise, and she has begun drafting a script to copy everyone's past terminal conversations to the new organization.

She can drop the script. Claude Code CLI session history is stored locally, so it needs no migration. The organization provisions a Claude Enterprise account for each user, and developers then re-authenticate. Each developer first removes leftover Console credentials such as `ANTHROPIC_API_KEY`, `ANTHROPIC_AUTH_TOKEN` or an `apiKeyHelper` setting, because these silently override the new login and keep billing the Console organization. The developer then runs `claude` and `/login`, selects "Claude account with subscription", chooses the Claude Enterprise organization, authorizes, and confirms the result with `/status`.